**Q:** I thought anyone with my approval link could try the app before launch. A contractor got bounced back with `access_denied`, and our Claude Platform OAuth app isn't published yet. Related?

**A:** Very likely. While an app isn't live, a person who isn't on its **Test users** list can't link. When they click the button that returns to your app, your redirect URI receives `error=access_denied` with your `state` value.

This cause is on your side, and you have two fixes: add the contractor as a test user, or publish the app. After either one, send them to approve with a new pushed authorization request. Claude Platform OAuth and its linked billing are in beta, so behavior can change.